**`context: fork` skills in Claude Code 2.1.218**

`context: fork` marks a Claude Code skill whose default behavior changed in version 2.1.218. From that release, skills carrying this line run in the background unless they say otherwise. The opt-out is made per skill, with `background: false`. A forked skill that should not run in the background therefore carries both lines:

```yaml
context: fork
background: false
```